**Healthy** and **Failing** are statuses shown under **Delivery** on the Claude Console's OpenTelemetry settings page. Expect **Healthy** for a destination (the OTLP endpoint that receives Claude API spans) once a Messages API request or a Managed Agents session has run in a workspace that it covers. The status can take about a minute to appear. **Failing** comes with a detail: hovering over it reveals the last error.